**Q: Building a model allowlist for our Claude Managed Agents multiagent config. Exact IDs by family, please.**

Multiagent orchestration (beta) supports these models:

- **Opus:** claude-opus-5-6, claude-opus-5-5, claude-opus-5, claude-opus-4-8, claude-opus-4-7, claude-opus-4-6, claude-opus-4-5-20251101
- **Sonnet:** claude-sonnet-5-6, claude-sonnet-5-5, claude-sonnet-5, claude-sonnet-4-6
- **Haiku:** claude-haiku-5-5, claude-haiku-4-5-20251001
- **Fable:** claude-fable-5-2, claude-fable-5-1, claude-fable-5
- **Mythos:** claude-mythos-5-2, claude-mythos-5-1, claude-mythos-5, claude-mythos-preview

That makes 20 IDs in total. Six of them are 4.x models, thirteen are 5.x models, and claude-mythos-preview is the remaining one. Copy the IDs exactly, since two of them, claude-opus-4-5-20251101 and claude-haiku-4-5-20251001, carry a date suffix while the others do not.